**`rbac_roles` endpoints are read-only**

The `rbac_roles` endpoints of the Admin API expose a Claude Enterprise organization's custom roles for reading only. They list roles, return one role by ID, and list the permissions that a role grants. None of them changes a role, because custom roles are managed in claude.ai organization settings. With the Python SDK and a key holding `read:members`:

```python
client = anthropic.Anthropic()

roles = client.beta.organization.rbac_roles.list(limit=20)

for role in roles:
    print(f"{role.id}: {role.display_name}")
```